A backend developer at a travel startup needs one of his team's agent credential stores to send an extra beta value with its requests. He isn't sure whether he has to repeat the values that are already being sent.

He doesn't. In the Anthropic Terraform provider (public beta), the `anthropic_beta_vault` resource, which manages a vault of credentials for use by agents during sessions, has an optional `betas` argument of type List of String. Its values are sent in the `anthropic-beta` header in addition to two other sets:

- `managed-agents-2026-04-01`, which is always sent.
- The provider's own `betas`, configured on the provider.

So the resource-level list needs to hold only the extra value that he wants for this vault. If he omits `betas` from the resource, the `anthropic-beta` header still carries `managed-agents-2026-04-01` and the provider's values.